**Anatomy of one entry in a Claude Message Batch**

Every entry submitted to the Message Batches API, which processes Messages API requests asynchronously at 50% of standard prices, has two layers in the Anthropic Python SDK. The outer layer is a `Request`, imported from `anthropic.types.messages.batch_create_params`, and it takes two values: a `custom_id` that names the entry and a `params` value that describes the call. The inner layer is `MessageCreateParamsNonStreaming`, which comes from a different module, `anthropic.types.message_create_params`.

```python
from anthropic.types.message_create_params import MessageCreateParamsNonStreaming
from anthropic.types.messages.batch_create_params import Request

requests = [
    Request(
        custom_id=f"classify-{i}",
        params=MessageCreateParamsNonStreaming(
            model="claude-haiku-5-5",
            max_tokens=1024,
            output_config={"effort": "low"},
            messages=[{
                "role": "user",
                "content": f"Classify as positive/negative/neutral (one word): {text}"
            }]
        )
    )
    for i, text in enumerate(items_to_classify)
]
```

This code follows Anthropic's end-to-end batch example, which labels texts in bulk. The variable `items_to_classify` is a list of strings, and each string gets a request of its own, with IDs running `classify-0`, `classify-1` and onward.

The inner layer holds the settings. `output_config={"effort": "low"}` sits beside `model`, `max_tokens` and `messages`, which means that effort belongs to the individual request within the batch.

A `max_tokens` of 1024 may look generous for an answer of one word. The reason lies in the model: Claude Haiku 5.5 (`claude-haiku-5-5`) thinks by default, and the tokens that it spends thinking count toward `max_tokens`. The limit therefore has to cover the thinking as well as the label, and Anthropic's example pairs 1024 tokens with low effort for this job.